**Q: I'm on Windows and would like Claude Code to run PowerShell. When did that arrive, and were there any safety checks around it?**

Claude Code 2.1.84 added the PowerShell tool for Windows. It launched as an opt-in preview, so at that release you had to choose to enable it. It is documented at https://code.claude.com/docs/en/tools-reference#powershell-tool.

Two safety improvements came around the same time. Version 2.1.84 improved detection of dangerous removals of Windows drive roots, such as `C:\` and `C:\Windows`. The next release, Claude Code 2.1.85, improved PowerShell dangerous command detection.